The technical lead on an architectural visualization team is weighing an Unreal Engine upgrade. Their app hosts Zoom meetings, and she wants to learn about known inconsistencies and anything that trails behind before she approves the work.

The partner-built Zoom plugin for Claude, in the `partner-built/zoom-plugin` directory of Anthropic's `knowledge-work-plugins` repository, names a file for this. Its Meeting SDK reference `references/unreal.md` covers the wrapper, the Unreal version of Zoom's Meeting SDK, and says to use `../unreal/references/versioning-and-compatibility.md` "for known contradictions and lag risks." Resolved from the repository root, the path is:

```text
partner-built/zoom-plugin/skills/meeting-sdk/unreal/references/versioning-and-compatibility.md
```

Her concern is a familiar one: the same reference lists validating wrapper version compatibility with the Unreal Engine version among its common question patterns. The pointer file does not spell out the contradictions itself, so she reads the versioning file for them.